**`"@name"` references to shared locals in Claude Approvals**

`"@name"` is how a repository's Claude Approvals policy file, `.claude/approvals.yml`, refers to a local, a named definition written in a policy file. To use one local in several repositories, define it in the organization's policy file and merge that into the config repository first. After the merge, write `"@name"` in each repository's policy file. Remove those references before deleting the shared local, because Approvals refuses policy files that still point to it.